When a request to the Claude beta Messages API needs to include an MCP (Model Context Protocol) tool's result among its input messages, the smallest valid block has only a type and a string `tool_use_id`. Everything else can be left off: the result's `content`, a true-or-false `is_error` flag, and a `cache_control` setting. The block that works this way on POST `/v1/messages` is the one with `type: "mcp_tool_result"`.

```json
{
  "type": "mcp_tool_result",
  "tool_use_id": "TOOL_USE_ID"
}
```